**Q: What do we gain and lose if I apply the HIPAA configuration for Claude Code and Cowork? I'm the Primary Owner and would like to try it for a month.**

A trial isn't possible, because the Primary Owner can't remove this configuration once it is applied. What your HIPAA-enabled Claude Enterprise organization gains is coverage: the Business Associate Agreement (BAA) then covers Claude Code (local mode), meaning the terminal and the Code tab of Claude Desktop, and Cowork (local mode), meaning Cowork in Claude Desktop. What you give up is cloud features. Claude Code cloud sessions, Claude Code Remote Control, and Cowork in the cloud are examples of what stops being available. The configuration is currently limited to organizations that have an Anthropic account team.